**Do I have to roll back the egress gateway install? `helm upgrade cma` stopped partway and mentions `.spec.replicas`. Self-hosted Claude Managed Agents on Kubernetes.**

Scaling one deployment and retrying is enough. The upgrade that moves sandboxes to `gateway` egress mode, in which they reach the internet through the `cma-egress` proxy, can stop on a conflict over `.spec.replicas`. Set the `cma-dispatcher` deployment to one replica and repeat the same upgrade:

```bash
kubectl -n cma scale deployment cma-dispatcher --replicas=1
helm upgrade cma kubernetes/chart --namespace cma -f cma-values.yaml --wait
```

Run the Helm command from the top directory of the installed release's archive. If a tool such as Argo CD manages the deployment, leave its automated sync off until everything runs again and the tool's source matches what you deployed.